A base model that begins passing a skill's tests with the skill not loaded is sending a signal: the techniques the skill encoded may now be part of the model's default behavior. Anthropic reads this as a sign that the Agent Skill has become unnecessary rather than faulty. The situation arises mainly with capability uplift skills, which exist to fill gaps in the base model. Detecting it is the second of two important uses Anthropic names for evals built in skill-creator.